A news aggregator runs all of its headline-clustering workers as pods on Amazon EKS. The platform team wants them to sign in to the Claude API with as little AWS configuration as possible.

Workload Identity Federation offers a path for this. A workload in an EKS pod can skip the STS call and use a Kubernetes-projected service-account token. Kubernetes natively places an OIDC-compatible token inside the pod, and the Anthropic SDK reads it from a file path, such as the one exposed in `ANTHROPIC_IDENTITY_TOKEN_FILE`.

Compared with calling STS `GetWebIdentityToken`, this path has two fewer AWS configuration steps, and its mechanism is the same as Workload Identity Federation with Kubernetes. The limit is that it works only inside a pod. If the aggregator adds Lambda functions, EC2 instances or ECS tasks, those use the STS path, which also covers EKS.